Once a sampling value has qualified to stay after an upgrade to the `anthropic` Python SDK 1.x (API version `2023-06-01`, an accepting Claude model, code that relies on it), the call type determines the edit. In a batch created by `messages.batches.create()`, nothing moves: the `temperature`, `top_p` or `top_k` key remains in that request's `params` dict. In an ordinary call the keyword would raise `TypeError`, so the value shifts into a dict that is merged as-is into the request JSON, named `extra_body`.

```python
# Before
client.messages.create(..., model="claude-sonnet-4-6", temperature=0.2)

# After
client.messages.create(..., model="claude-sonnet-4-6", extra_body={"temperature": 0.2})
```